# Decision guide: Creative Value Lens or Production Lens?

Claude Academy's course AI Fluency for Creative Work pairs two analytical tools. The Creative Value Lens comes first, and it names the three kinds of value that creative work produces: Creative Expression, Human Connection, and Distinctiveness. Its partner, the Production Lens, arrives in the following lesson. The division between them is that the Value Lens describes what a work is for and the Production Lens describes what the work costs to make.

| Your question | Lens that fits |
|---|---|
| What is this work for? | Creative Value Lens |
| What kinds of value does this piece produce? | Creative Value Lens |
| If AI touched it, is it still mine? | Creative Value Lens |
| Do my audience and I want the same things from this work? | Creative Value Lens |
| What does this work cost to make? | Production Lens |

**When authorship is the worry.** The question "if AI touched it, is it still mine?" is known in the course as the authenticity question. The Creative Value Lens lesson sets out to help creators answer it better, so a novelist uneasy about AI's role in a draft should begin there.

**When you and your market seem to disagree.** A creator's priorities can differ from those of an audience or market, and the Value Lens lesson holds that such mismatches deserve to be surfaced and named. A designer who cares most about Distinctiveness, working for clients who care most about Connection, has found a mismatch that can be stated in the lens's own terms.

**When the concern is cost.** Questions about what it takes to make the piece belong to the Production Lens.